**How do I install the Terraform provider for Claude Platform?**

*I'm fairly new to Terraform. Do I download Anthropic's provider from somewhere by hand, or is there a command for it?*

Terraform fetches it for you. Declare the Anthropic Terraform provider (in beta) in your configuration, and `terraform init` installs it from the Terraform Registry. Start in an empty directory and create `main.tf` with this `terraform` block:

```hcl
terraform {
  required_providers {
    anthropic = {
      source = "anthropics/anthropic"
    }
  }
}
```

Then run the install step from that directory:

```bash
terraform init
```

Copy the `source` value exactly: the namespace is `anthropics`, with a final "s", and the provider name is `anthropic`. You need Terraform 1.11 or later, along with the `ant` CLI.